**Q: The authorities came from my own intake and our house template, so `/demand-draft` treats those as good. Only the blanks need checking, correct?**

Not correct. The `/demand-draft` skill in Anthropic's litigation-legal plugin regards every `[CITE:___]` placeholder, and any citation pulled from the intake or the seed doc (the house template letter), as unverified until a human runs it through a citator. Before sending, each case, statute and regulation should be checked in a legal research tool: Westlaw, CourtListener, Trellis, Descrybe or your firm's platform. The check covers accuracy, good-law status and subsequent history. The reason the skill gives is that fabricated or misquoted citations in sent demand letters and filed documents have resulted in sanctions.